**Q: I already track my glucose and meals in Levels. Can I get Claude to work with that data?**

Yes. Levels has a connector in the Claude marketplace, listed at claude.com/marketplace/plugins/levels, and the listing has an "Add to Claude" link. Levels connects a continuous glucose monitor, food logs and lab results, and the connector brings your Levels glucose, meal and lab data into Claude. It works in two directions. You can ask about your data in plain language, and you can log entries directly from the chat. The listing sums this up in one line: "Use your Levels glucose, meals and lab data in Claude, and log from the chat."